The computer use toolset, `computer_toolset_20260801`, receives coordinates from Claude in the pixel space of the full-display screenshots that Claude was shown. When the real screen is larger than the model's image limit, the application resizes every screenshot, remembers the scale factor, and divides Claude's coordinates by it. Nothing beyond this resize and rescale in application code is required. In this Python handler, `scale` is the factor applied to the screenshot and `perform_click` is the application's own click function:

```python
def execute_click(x, y):
    screen_x = x / scale
    screen_y = y / scale
    perform_click(screen_x, screen_y)
```